Does the hosting choice decide whether Claude can reason between tool calls? Not among these options, which all have stable availability: Amazon Bedrock, Amazon Bedrock (bedrock-runtime), Claude Platform on AWS, Microsoft Foundry, the Claude API, and Claude Models on Google Cloud in its Anthropic managed and Google managed forms. The exception for Claude Haiku 4.5 and Claude Opus 4.5 is also the same everywhere, as both require deprecated extended thinking along with the beta. The feature in question is interleaved thinking.